**Retrying a failed refresh in sign-in with Claude**

The refresh retry rule for signing in with Claude, a beta service on Claude Platform, covers three outcomes: no response, a 429, and a 5xx. In each case the app retries with the same `refresh_token`, after waiting at least as long as any `retry-after` header says. If the earlier request did complete, the retry gets `invalid_grant`. The app then needs to sign the person in again.